**Duplicate work orders and counts far apart**

When two counts differ by an order of magnitude, one of them is measuring something different, so the report should state which count it relied on and give the reason. When one production work order shows up twice with different quantities, both records should be shown instead of one being chosen quietly. Treating such conflicts as findings is part of "Absent is not zero, and stale is not current," the guidance shared across Anthropic's Claude for Manufacturing plugin.